**`CLAUDE_CODE_WORKFLOW_PREFIX_STAGGER_MS`**

`CLAUDE_CODE_WORKFLOW_PREFIX_STAGGER_MS` sets the longest time, in milliseconds, that Claude Code holds back agents at the start of a fan-out in a dynamic workflow. Its default is `5000`, and `0` turns the hold off. The hold applies when several matching agents, ones sharing the same prompt-cache prefix, start at once: the first goes ahead, the rest wait until its response begins, and then they are released together. Their first requests then read the prefix the first agent cached rather than each processing it uncached.